Priya's operations dashboard shows a configuration file that it reads from a Model Context Protocol (MCP) server. To stay current, it rereads the file every few seconds, although the contents rarely change. She wants to reread it only after an edit.

`notifications/resources/updated`, typed as `ResourceUpdatedNotification` in the MCP 2026-07-28 specification, fits her goal. The server sends it to inform the client that a resource has changed and may need to be read again. It isn't sent for every resource. The server sends it only for resources the client opted in to through the `resourceSubscriptions` field of a `subscriptions/listen` request. Priya puts `file:///project/config.json` in that field, drops her timer, and rereads when a message like this one comes in:

```json
{
  "jsonrpc": "2.0",
  "method": "notifications/resources/updated",
  "params": {
    "_meta": {
      "io.modelcontextprotocol/subscriptionId": "listen-1"
    },
    "uri": "file:///project/config.json"
  }
}
```